Four Word documents come out of a single command when a lesson is differentiated on the Word path, and that command is run in the same turn. It passes `differentiation.json` and the output directory to a script named `render_all.sh`:

```bash
bash scripts/render_all.sh differentiation.json "$OUTPUT_DIR"
```

This is the rendering step of k12-lesson-differentiation, the skill in Anthropic's anthropics/k12-teacher-skills GitHub repository that adapts an existing lesson into tiered versions.